**I assumed the Automations.app proposal plugin came from an anonymous developer nobody had checked. Am I wrong?**

You are mistaken about that. In the Claude marketplace, "Proposal & eSign Proposals - Automations.app" shows the developer tier Verified. The marketplace defines the tier this way: "Verified plugins come from developers whose identity Anthropic has verified." The maker named on the listing is Automations.app, so Anthropic has verified the identity of that developer. Keep the wording of the definition in mind: what it says has been verified is the developer's identity. The plugin itself is listed for writing business and marketing proposals, drafting contracts and client documents, and preparing them for e-signature.